Outreach-composer, a skill in Anthropic's Small Business plugin, can learn an owner's writing voice from more than sent mail in Gmail or Microsoft 365. It also accepts logged emails and notes from HubSpot, the owner's website and published writing (which it calls weaker but real evidence), and three pasted emails the owner was happy with. When there is no sample at all, the skill tells Claude to say so and ask for three, since a guessed voice yields exactly the generic copy the owner is trying to avoid.